The build for a music-lesson scheduler fails with "cannot find symbol". Its developer wanted a ready-made constant to switch on a pre-release Claude capability, and he assumed that it sat beside the other pre-release classes, so he wrote `import com.anthropic.models.beta.messages.AnthropicBeta;`.

That path is one level too deep. In the Claude API Java SDK, `AnthropicBeta` is the class that supplies beta-flag constants, and its package is `com.anthropic.models.beta`. The similar-looking `com.anthropic.models.beta.messages` is a different package, which holds the request and response types for `client.beta().messages()`.

A class that uses both draws on two packages:

```java
import com.anthropic.models.beta.AnthropicBeta;                // beta flags
import com.anthropic.models.beta.messages.BetaMessage;         // beta response
import com.anthropic.models.beta.messages.MessageCreateParams; // beta request
```

Removing `.messages` from the `AnthropicBeta` import fixes the scheduler's build.